An agent in Claude Managed Agents (beta) is a persistent object. It gets created a single time, and later work refers to it by its ID. In the Anthropic Rust SDK, the ID is the `id` field of what `client.beta().agents().create(params)` returns, and that value is the handle to keep for all subsequent use.

```rust
let agent_id = client.beta().agents().create(params).await?.id;
```